**"How it was built" in the claude-code-playground template**

"How it was built" is a section of the entry README template in anthropics/claude-code-playground, the Anthropic DevRel team's repository of Claude Code setups, skills and demos. It asks the author of an entry for four items:

- **Model:** the model or models used.
- **Prompt(s):** the exact prompt or prompts, inline or in a `prompts/` folder.
- **Transcript:** a link to the session transcript if it can be shared, otherwise a statement of why not.
- **Iterations:** what was tried, what did not work and what was changed.